**Half of our staff have addresses on our organization's domain, and the rest use a partner organization's email. Does everyone have to switch to matching addresses before we set up Claude for nonprofits?**

No switch is required. Members of a Claude for nonprofits team don't all need the same email domain, so your mixed group can be on one team. Anthropic has guidance on allowed email domains if you want the details.

The one address that does matter is the one used for nonprofit verification. To move an existing full-priced Team plan to nonprofit pricing, an owner has to be signed in with that email.